Tight response-time targets and a small budget point a general-purpose embedding project on Voyage AI toward the option with the lowest latency and cost, which is `voyage-4-lite`. When the best quality is the priority, the recommendation shifts to `voyage-4-large`. A project that sits between those goals and wants balanced performance should take `voyage-4`. These three are the models Voyage AI recommends when the text belongs to no specialized domain.